After a round of SDK upgrades, the team behind a veterinary clinic's appointment assistant compares outgoing traffic. The Java backend used to send two secrets to the Claude API on every call. It now refuses to build its client, and the C# and Go helpers fail too.

The cause is a rule in the SDK releases that use API version `2026-10-21`: C# v13, Go v2 and Java v3. An API key and an authentication token now share a header, so a client holds exactly one credential. C# v12, Go v1 and Java v2 sent both, each in its own header, whenever the client had both.

Each service should pass only the credential it needs. Passing two throws an `ArgumentException` in C#, makes `build()` throw an `IllegalStateException` in Java, and makes every request fail in Go.